A wrong board consent on a major action is a one-way door, and mistakes happen precisely under urgency pressure. Those two points, and not any inability of the plugin to produce the draft, are the stated grounds for routing same-day consents on major actions through outside counsel review. The reasoning belongs to the written-consent skill, one of the skills in the corporate-legal plugin of Anthropic's GitHub repository anthropics/claude-for-legal.